**Restoring a backup of `data/` for a Docker Compose MCP tunnel**

The restore-a-backup procedure recovers a Claude Enterprise MCP tunnel on Docker Compose when all of its `data/` directory was lost and a current backup exists. It has three steps, done in order:

1. Restore `data/` with the same owner and mode.
2. Update the server certificate, because the restored one can be expired.
3. Create both containers again.